**Deciding on a prompt and a model**

Developers building on Claude need to check whether their prompts work and to pick which model to use. Both questions can be approached by running a modest test against data of their own. That test is a small eval (evaluation), and the method is one of the subjects in Build with Claude on Claude Academy, at academy.claude.com.